**Is an installed CLI recent enough for Anthropic-managed Google Cloud?**

Consider two laptops, one with version 1.38.0 of Anthropic's command-line tool and one with 1.41.0. The first disregards the settings for Claude Models on Google Cloud (Anthropic managed) and might send its traffic to the Claude API, as anything below 1.39.0 can. The second is past that cutoff but short of the recommended mark. Both should move to the latest `ant`, 1.43.0 or later, and anyone running `ant apply` should also check that command's separate version requirement.